**Case study: two engineers disagree about an invoice-matching job on Claude Sonnet 5**

An invoice-matching service had just moved from Claude Sonnet 4.6 to Claude Sonnet 5 on the Claude API. It ran at `low` on the effort parameter, which trades intelligence against token spend. Simple matches were fine, but invoices split across several orders showed shallow reasoning.

Priya proposed `max`. Tomas objected that `max` means absolute maximum capability with token spending unconstrained, more than this job's budget could justify. He preferred staying at `low` and adding a prompt line.

Priya pointed out the flaw in that order. `low` is reserved for short, scoped tasks and latency-sensitive workloads that are not intelligence-sensitive, and Claude Sonnet 5 risks under-thinking moderately complex tasks there. For shallow reasoning on complex problems, raising effort to `high` or `xhigh` comes before prompting. A line such as the following belongs where latency requires `low`, and direct prompting also gives finer control at `medium`:

```text
This task involves multistep reasoning. Think carefully through the problem before responding.
```

The job ran overnight, so latency did not require `low`.

They split the traffic. Multi-order invoices went to `high`. Single-order invoices went to `medium`, the level for cost-sensitive cases that accept less intelligence for fewer tokens. Tomas liked that Claude Sonnet 5 respects effort strictly, especially at the low end, and keeps to the request at `medium` and `low` without adding unrequested work.

For the comparison report, Tomas first lined up each effort name with the same name on Claude Sonnet 4.6. Priya had him redo it by measuring thinking length on both models and pairing settings with similar observed lengths, which is how the two models should be matched in a benchmark.